The Claude apps gateway handles telemetry in two steps. First, the Claude Code client stamps a usage metric for every request. Second, the gateway relays that metric over the OTLP protocol to a collector, the system that receives the usage data. The customer configures and operates the collector, which sits in the customer's network and follows the customer's retention schedule.